Nobody notices the renewal notice window, and the customer is locked in for another year at a higher price. That scenario is why Claude examines how long a renewal term runs (matching the initial term, longer, or a multi-year auto-convert), how many days before renewal cancellation notice is due, how notice must be given (email, written notice to legal, portal-only or certified mail), and the renewal price (same, CPI-capped, then-current list or uncapped discretionary). Anthropic's saas-msa-review skill, part of the claude-for-legal commercial-legal plugin, sets this check and calls the scenario the most common SaaS failure.